**Q: My machine was offline for a while, and now Claude Code says some sessions ended. I can just resume them once I'm reconnected, right?**

Unfortunately not. The message reads `N sessions ended while this machine was offline — the environment was cleaned up on the server and can't be resumed.`, where `N` is the number of sessions affected.

Those sessions depended on an environment on the server, and that environment was cleaned up. Because it is gone, the sessions cannot be resumed, and being back online doesn't change that. Claude Code lists this message among its network errors.